**Updating the self-hosted Agent Proxy in Kubernetes**

The self-hosted Agent Proxy in Kubernetes is updated by rolling out a new proxy image that contains the new Claude Code, then waiting for the rollout. The Claude Code version matters because it pins the proxy version. Update every copy of the proxy before updating its runners. If the proxy's secrets file has an `identity:` entry, limit its cloud access first, since a newer proxy can allow cloud calls that the current one refuses.